**Inline `tool_definition`: the four supported platforms**

An inline `tool_definition`, carried in a `tool_addition` block, changes a Claude tool's definition partway through a conversation. It needs the `inline-tools-2026-09-15` beta header and works on these platforms:

- Claude API
- Claude Platform on AWS
- Claude Models on Google Cloud (Anthropic managed)
- Microsoft Foundry

Bedrock Mantle and Vertex are not on the list. The only tool-change header there is `mid-conversation-tool-changes-2026-07-01`, which works by reference.